A rheumatologist in Texas has heard about heart patients being flagged by AI at another institution and asks whether anything similar is planned for his field. Anthropic's customer story on Qualified Health and the University of Texas System says it is.

Building on success at the University of Texas Medical Branch (UTMB), where the work began in cardiology, the initiative started expanding system-wide. The stated plan is that by the end of 2026, new deployments will help health systems across Texas identify patients eligible for evidence-based treatments in five more areas: primary care, vascular, gastrointestinal, rheumatology, and neurology. The tool is Qualified Health's platform, built with Claude Sonnet 4.5, which surfaces eligible patients into clinicians' workflows for review. The end-of-2026 date describes planned deployments rather than completed ones.